Planning a maintenance window for an MCP tunnel upgrade in Claude Enterprise means allowing outbound 443 TCP for two stages. Verification happens beforehand and needs two hosts, `tuf-repo-cdn.sigstore.dev` and `us-docker.pkg.dev`; the tool that performs it is cosign. The upgrade stage needs a registry, which can be `us-docker.pkg.dev` or a mirror of your own, and the clients that connect to it are Helm, cluster nodes, and Docker. A first install follows the same pattern.